A call to `/v1/organizations/ip_allowlist` that succeeds from a newly added range doesn't show that your applications can use that range yet. These beta Claude Admin API endpoints pick up a change in seconds, while the apps themselves should be tested after roughly 15 minutes. That gap shapes how to replace a range in use on the IP allowlist. The old range remains while the new one is added and verified, the traffic shifts over next, and the old range is dropped last, by a request from an address that will still be listed.